Three researchers are drafting a grant proposal. One of them asks Claude for a paragraph, pastes it into a file, and emails the file around. By Wednesday there are four versions and nobody knows which is current.

Claude Docs suits this kind of work. It creates documents that you write with Claude and your team in real time, so the three researchers and Claude work on the same proposal together instead of passing copies back and forth.

To begin, one of them asks for a doc in the unified Claude experience, where chat and Claude Cowork share a single conversation, and describes the proposal. The text can then be edited by hand, or the researcher can tell Claude what to change. The doc can be shared by link or exported.